**Describing a function so that Claude can call it**

A developer building an investing newsletter has a function that returns a share price for a ticker symbol. He wonders how to tell Claude that the function exists and what argument it expects.

He adds a client tool definition, for a tool his own code runs, to the `tools` array of his Claude API request. In a Message Batch, that array sits in each request's `params`. A definition has a `name`, a `description` and an `input_schema`. The description is optional but strongly recommended. The `input_schema` is a JSON schema for the `input` that the model will produce in `tool_use` content blocks.

```json
{
  "name": "get_stock_price",
  "description": "Get the current stock price for a given ticker symbol.",
  "input_schema": {
    "type": "object",
    "properties": {"ticker": {"type": "string"}},
    "required": ["ticker"]
  }
}
```